Explicit fields in a configuration profile, the named settings file read by the Anthropic SDK and the `ant` CLI, are never overridden by environment variables once that profile is loaded. The environment only supplies fields that the profile omits. If the active profile for Workload Identity Federation contains the line below, exporting `ANTHROPIC_WORKSPACE_ID` changes nothing about `workspace_id`. If the line is absent, the variable fills the gap.

```json
"workspace_id": "wrkspc_..."
```